**Back-of-envelope: pricing the fourth question in a cached Claude chat**

Suppose a Python service talks to Claude Opus 5.6 through the Anthropic SDK with automatic prompt caching, where a single top-level argument replaces per-message markers:

```python
client = anthropic.Anthropic()

response = client.messages.create(
    model="claude-opus-5-6",
    max_tokens=1024,
    cache_control={"type": "ephemeral"},
    system="You are a helpful assistant that remembers our conversation.",
    messages=history,  # plain user and assistant messages
)
print(response.usage.model_dump_json())
```

The user sends a fourth message while the previous 5-minute cache entry is still alive. The system reads everything from the system prompt through User(3) out of the cache and writes only Asst(3) and User(4); the code moved no marker to get this. Assume 30,000 tokens read and 2,000 written.

| Model | Read rate | Reads | 5-minute writes (1.25x) | Input total |
| --- | --- | --- | --- | --- |
| Claude Opus 5.6 ($4 base) | 0.05x, $0.20 / MTok | $0.006 | $0.010 | $0.016 |
| Claude Opus 5 ($5 base) | 0.1x, $0.50 / MTok | $0.015 | $0.0125 | $0.0275 |
| Claude Fable 5.2 ($8 base) | 0.025x, $0.20 / MTok | $0.006 | $0.020 | $0.026 |

Uncached, the same 32,000 tokens cost $0.128 on Opus 5.6. The read column shows why the rate must be looked up per model: 0.1x is standard, 0.05x covers Opus 5.6, Opus 5.5, Sonnet 5.6 and Sonnet 5.5, and 0.025x covers Fable 5.2, Mythos 5.2, Fable 5.1 and Mythos 5.1.

Two adjustments remain. Modifiers such as the Batch API discount, long context pricing and data residency stack with these multipliers. On Claude Haiku 5.5, which has separate prices up to and over 100,000 tokens, this prompt's length is 32,000 tokens rather than 2,000, because cache reads and cache writes both count toward it.